**Q: How do I get a list of my memory stores into Terraform with the Anthropic provider, and what do I get back for each one?**

Use the `anthropic_beta_memory_stores` data source in the Anthropic Terraform provider, whose official source address is `anthropics/anthropic`. The provider is in public beta, so breaking changes may require updates to your configuration.

```hcl
data "anthropic_beta_memory_stores" "all" {}
```

The results arrive in `items`, a read-only list with one object per memory store. Each object has seven attributes: `id`, `name`, `description`, `metadata`, `created_at`, `updated_at` and `archived_at`. The `metadata` attribute is a map of strings, and the other six are strings. The three timestamps use RFC 3339 format, and `archived_at` is `null` for a store that hasn't been archived.